**Which IDs come back with a successful Claude API call?**

*Designing our log schema. I remember the Claude API returning a request ID header, and I think that's the only identifier. Am I out of date?*

There are more. A successful response includes three identifying headers side by side:

```http
HTTP/1.1 200 OK
request-id: req_018EeWyXxfu5pfWkrYcMdjWG
anthropic-organization-id: 0d0e7a3b-52f1-4c7e-9a51-3f6f2f7c1b9e
anthropic-workspace-id: wrkspc_01JwQvzr7rXLA5AGx3HKfFUJ
```

Give your schema a column each for `request-id`, `anthropic-organization-id` and `anthropic-workspace-id`. The last holds the `wrkspc_`-prefixed ID of the workspace that the API key or access token resolved to, including the default workspace. Make that column nullable, because the header is absent when the credential resolves to no workspace (as on Admin API requests) or when the request fails before authentication completes, such as on a 401.